Access restrictions on the MCP server are the way to limit which members of a Claude Enterprise organization use a server reached through an MCP tunnel. A route, which the tunnel's proxy follows to forward requests to a Model Context Protocol (MCP) server, can be called by Claude on behalf of any member. A rule such as "only these members may use this server" therefore has to be enforced by the server that the route points to.